`--web` widens what `ant beta:sessions connect` (`ant` CLI 1.32.0 or later) follows in a multiagent Claude Managed Agents session. With the flag, the browser viewer follows every thread. Without it, the terminal view follows the primary thread alone, which includes the messages exchanged between the agent the session runs and the agents it delegates to. Both views let you send messages, interrupt the agent, and allow or deny a tool call.

```bash
ant beta:sessions connect sesn_011CZkZAtmR3yMPDzynEDxu7 --web
```